The two-cell ablation compares two versions of a Claude prompt on an eval: a cleaned opener, and the same cleaned opener with a suspect block added. It is cheap, and it settles whether the block is load-bearing, meaning whether results depend on it. In one measured case the suspect block was a forced-reasoning ritual. The two cells came within 2% of each other on cost and tied exactly on the held quality gate, so the ritual was dead weight at the scale the test could detect.